An admin auditing Claude Enterprise increase requests might find one resolved in the member's favor that nobody on the team recalls approving. Two other events produce that result: another admin action raised the member's spend limit, or Anthropic support raised a spend limit on behalf of the organization. The Spend Limits API records these outcomes with the same `status` that follows an explicit admin approval, and that status is `approved`.